A 600k-word body of text fits under the estimate for older Claude models, about 750k words in 1M tokens, but exceeds the newer estimate of roughly 555k words (or 2.5M Unicode characters). For a smaller window, 200k tokens is roughly 150k words. The gap between the two 1M-token figures comes from the current Claude tokenizer, which Anthropic introduced with Claude Opus 4.7.